For months, a developer at a bicycle maker has maintained a browser extension that looks at each employee's message to Claude and greys out the send button when her rules object. It breaks with every browser update, and it never sees the tool calls in a conversation.

Because the company has a Claude Enterprise organization, Inference hooks can take over this job. The feature sends whatever the organization chooses to check to an AI security server of the organization's choosing. Each item is held until that server returns a verdict, allow or deny, and this happens before Claude processes it. By default, the checked items are prompts and tool calls. In beta, Inference hooks can also check uploaded files and their Microsoft Purview sensitivity labels (MIP labels). Her rules move from the extension to the server.